Priya builds a Windows desktop tool that should grab frames of whatever slides a presenter shows in a Zoom meeting. She has joined the meeting from C++ but doesn't know what to set up before capturing anything.

The screen share raw data capture example for the Zoom Meeting SDK on Windows, part of the partner-built Zoom plugin in Anthropic's knowledge-work-plugins repository, starts with `initializeShareCapture`. It asks the `IMeetingService` for two controllers: an `IMeetingShareController`, which lists who is sharing, and an `IMeetingRecordingController`, which starts raw recording. If either is null, it prints an error and returns. Otherwise it creates a `ZoomSDKShareRendererDelegate`, the example's class that receives frames.

```cpp
void initializeShareCapture(IMeetingService* meetingService) {
    g_shareController = meetingService->GetMeetingShareController();
    g_recordController = meetingService->GetMeetingRecordingController();

    if (!g_shareController || !g_recordController) {
        std::cerr << "Failed to get controllers" << std::endl;
        return;
    }

    g_shareDelegate = new ZoomSDKShareRendererDelegate();
}
```